Olu builds internal tools, and he wants a Kanban board where dragging the ticket "optimize website performance" into the "in progress" column actually starts the work. The agent will need the site's code and the auditing tools ready from the start.

In Claude Managed Agents, this is a session: an individual run that the developer's back end creates. Olu first configures an environment, which is a sandbox with the packages he chooses, here with Lighthouse and Puppeteer pre-installed. When the ticket moves, three things happen. His back end creates a session, the session points to that environment, and his GitHub repository gets mounted into the session's container. Claude then has both the codebase and the tools, and can run the audit, compress images, inline CSS and defer scripts.